`bedrock-runtime`, an Amazon Bedrock endpoint, lists Claude message streaming as stable, with one caveat: it does not stream plain server-sent events. The other platforms on which streaming is stable are the Claude API, Amazon Bedrock, Claude Platform on AWS, Microsoft Foundry, and Claude Models on Google Cloud, in its Anthropic managed form as well as its Google managed form.